# Don't rely on a hook filter to allow or block commands

Owen administers a shared build repository and wants a firm rule about which shell commands Claude Code may run. His plan is a hook, a user-defined command triggered at a lifecycle point, with an `if` pattern such as `Bash(git *)` deciding when it applies.

The `if` field, which filters a hook handler by tool name and arguments, is not the right foundation for that rule. Its matching is best-effort: if Claude Code is unable to break the Bash input into subcommands, it skips the pattern and runs the hook regardless. Owen's script may therefore be invoked for commands that have nothing to do with git.

To enforce an allow or a deny, Owen should use Claude Code's permission system instead of a hook. The `if` field remains useful for reducing how often a hook script runs.